**Where the Anthropic SDK for Ruby keeps its documentation**

The Anthropic SDK for Ruby, developed in the GitHub repository anthropics/anthropic-sdk-ruby, gives Ruby applications access to the Claude API. Its documentation lives at platform.claude.com/docs/en/api/sdks/ruby. The repository's CONTRIBUTING.md covers documentation changes in one instruction: anyone who wants to suggest a change to that documentation should open an issue.